# Plugin marketplaces and how the Claude API lists them

Every Plugin in a Claude Enterprise organization lives in a plugin marketplace. Some marketplaces belong to the organization, and others are the personal marketplaces of individual members. The List Plugin Marketplaces endpoint of the Claude API, `GET /v1/organizations/plugin_marketplaces`, returns both kinds, with the newest first. It is part of the Plugins API, which only Claude Enterprise organizations can use. Claude Platform (Claude Console) organizations have no access to it, and neither do organizations with HIPAA readiness enabled.

Marketplaces themselves are managed elsewhere. Creating a marketplace, connecting it to a repository and deleting it are all done in claude.ai, and the Plugins API performs none of these steps.

Each listed marketplace has a `source` field that says how Plugins get into it. The value `manual` marks a marketplace whose Plugins are uploaded. The values `github`, `gitlab` and `public_git` mark a marketplace that is synchronized from the Git repository its owner connected. Such a marketplace takes no uploads, so its Plugins come from the repository alone.

One `manual` marketplace has a special role. The library marketplace is owned by the organization and receives any upload that names no marketplace. It comes into existence the first time something is put in it, and the list includes it from that moment onward. An administrator who calls the endpoint before that first addition will not find a library marketplace in the results, and its absence is expected at that stage.